`AnthropicBedrockMantle(aws_region="us-east-1")` in Python builds the dedicated client for Claude in Amazon Bedrock, which serves the Messages API on the `bedrock-mantle` endpoint. TypeScript exports a class of the same name from `@anthropic-ai/bedrock-sdk`. This client is the one the SDK requires for SigV4, the AWS request-signing scheme. The standard `Anthropic` client can be pointed at the Bedrock URL as well, but that route accepts only a bearer token and never signs with SigV4.

```python
from anthropic import AnthropicBedrockMantle

client = AnthropicBedrockMantle(aws_region="us-east-1")
```